**Three tiers of policy for two-team billing in Claude apps gateway**

To give cross-team developers a choice of Bedrock billing profile while single-team developers stay pinned to their own, arrange the policies in three tiers. At the top is the group for the pair, allowing both ids. In the middle are the individual teams, each allowing one id. At the bottom, an empty match covers everyone else with `claude-opus-4-8` and `claude-sonnet-4-6`. In Claude apps gateway this is written under `managed.policies` in `gateway.yaml`:

```yaml
managed:
  policies:
    - match: {groups: [team-platform-and-data]}
      cli: {availableModels: [platform-claude-opus-4-8, data-claude-opus-4-8], enforceAvailableModels: true}
    - match: {groups: [team-platform]}
      cli: {availableModels: [platform-claude-opus-4-8], enforceAvailableModels: true}
    - match: {groups: [team-data]}
      cli: {availableModels: [data-claude-opus-4-8], enforceAvailableModels: true}
    - match: {}
      cli: {availableModels: [claude-opus-4-8, claude-sonnet-4-6], enforceAvailableModels: true}
```